**`VectorDB.load_data`**

`load_data(data)` fills the `VectorDB` class, a Python embedding store for schema retrieval in the Claude Cookbook guide "Text to SQL with Claude" (September 23, 2024). Each item in `data` needs a `"text"` key and a `"metadata"` key. The method embeds the texts with VoyageAI's `voyage-2` model in batches of 128, keeps the metadata and saves the store. Its work happens only when no embeddings are loaded, so calling it on a populated store has no effect.

```python
def load_data(self, data):
    if not self.embeddings:
        texts = [item["text"] for item in data]
        self.embeddings = [
            emb
            for batch in range(0, len(texts), 128)
            for emb in self.client.embed(
                texts[batch : batch + 128], model="voyage-2"
            ).embeddings
        ]
        self.metadata = [item["metadata"] for item in data]
        self.save_db()
```